`claude-opus-5-6`, the latest Opus model, replaces `claude-opus-4-6` in Anthropic's Python SDK example of moving from extended thinking (a manual budget) to adaptive thinking (Claude determines how much to reason). The example leaves `max_tokens=16000` untouched, drops the 10,000-token budget, and adds `output_config` with `high` effort, which is only an illustrative level.

```python
client = anthropic.Anthropic()

# Before
client.messages.create(
    model="claude-opus-4-6",
    max_tokens=16000,
    thinking={"type": "enabled", "budget_tokens": 10000},
    messages=[{"role": "user", "content": "..."}],
)

# After
client.messages.create(
    model="claude-opus-5-6",
    max_tokens=16000,
    thinking={"type": "adaptive"},
    output_config={"effort": "high"},
    messages=[{"role": "user", "content": "..."}],
)
```